**An empty attestation map may only mean a missing header**

A Claude API user profile (the beta record of a platform's end customer) can return `{}` for its attestations even when some are recorded. This can happen when the request lacks the `platform-efs-attestation-2026-11-05` beta header, which is needed to read them. With the header, each entry appears under its attestation key, for example `efs_edc_20261119`, and reports how the platform established it: `list` together with an `eligibility_list_id`, `policy`, or `unspecified` for one recorded with no method stated. The field in question is `policy_attestations`.